**Simplest way to test citation handling?**

*Want repeatable inputs for my citation-rendering code. Claude API, Python SDK. Mock a tool call?*

Skip the mock and place `search_result` blocks directly in the user message as top-level content:

```python
response = client.messages.create(
    model="claude-opus-5-6",
    max_tokens=1024,
    messages=[{
        "role": "user",
        "content": [
            {
                "type": "search_result",
                "source": "https://docs.company.com/api-guide",
                "title": "API Documentation",
                "content": [{"type": "text", "text": "All API requests require an API key."}],
                "citations": {"enabled": True},
            },
            {"type": "text", "text": "What do API requests need?"},
        ],
    }],
)
```

Testing citation behavior with known content is one of three situations this method suits. The other two are having results already fetched and processing multiple search results at once. It works in the Messages API; Managed Agents accepts search results only in tool results.